After every sales call, a rep has CRM fields to update, a follow-up email to write and notes to log, and across thousands of calls this work becomes a drag on revenue. Removing it takes more than a transcript, because the tasks themselves still have to be done. One platform built for that purpose uses AI agents that carry out this administrative work, with Claude on the Claude Platform doing the reasoning. The company behind it is Attention, the subject of an Anthropic customer case study.